App Attest lets an app on iOS or macOS call Claude straight from the device. Using it involves registering the app. The app gets a short-lived access token for one workspace in the organization, so there's no key to create, copy, or rotate. With App Attest, the app reaches Messages and token counting in that one workspace.